### Which requests carry the linked billing beta header?

**Asked by a backend developer:** Our shared Claude API client sends both linked billing requests and ordinary traffic. A teammate insists that all of it needs `user-profiles-billing-2026-10-01` now. Is he right?

**Answer:** He isn't. Linked billing is in beta on the Claude API, and its beta header is `user-profiles-billing-2026-10-01`, but the requirement follows one field. A request that sends `billing_policy` needs the header. A request without `billing_policy` can go out without it. In a shared client, add the header in the same code path that adds `billing_policy`, so the two always travel together and your ordinary traffic stays as it was.